**Q: I'd like web fetch to skip its cache. We're on Claude in Microsoft Foundry, hosted on Azure. Doable?**

Cache bypass isn't available on that hosting option. An Azure-hosted deployment supports only the basic versions of the two web tools, `web_fetch_20250910` for web fetch and `web_search_20250305` for web search. With only those versions, you don't get cache bypass, dynamic filtering, or response inclusion.

Naming a later tool version in the request won't get around this, since an Azure-hosted deployment answers it with `400 Bad Request` by design. Later versions of web search and web fetch are available on Foundry deployments hosted on Anthropic, so that is the hosting option to choose if you need them.